# Decision tree: which Claude label fits this spot in the interface?

Partners who integrate Claude Managed Agents (currently in beta) can work through these questions for each place in a product where Claude might be named.

**1. Does Claude need to be mentioned here at all?**
Claude branding is optional for partners. If the answer is no, stop here and use the product's own wording. If the answer is yes, Anthropic's lists of allowed and not-allowed names and visuals govern the choice, so continue.

**2. Does the product already have a name for its agent?**
If so, the allowed pattern is "{YourAgentName} Powered by Claude", with the existing name in place of the placeholder. An agent called Harbor would appear as "Harbor Powered by Claude".

**3. Is the spot a dropdown menu?**
"Claude Agent" is the preferred label for dropdown menus. "Claude Code Agent" and "Claude Cowork Agent" look similar, but neither is allowed.

**4. Is the surrounding menu already labeled "Agents"?**
In that case the single word "Claude" is allowed as the entry. The permission depends on that menu label. A menu titled "Assistants" or "Tools" does not meet the condition.

| Situation | Allowed text |
| --- | --- |
| Dropdown menu | Claude Agent (preferred) |
| Entry in a menu labeled "Agents" | Claude |
| Existing agent named Harbor | Harbor Powered by Claude |
| No reference to Claude | The product's own wording |